**Shouldn't I just run a PDF parser over the financial statements and send Claude the text? Turning pages into pictures seems like a detour.**

The Claude Cookbook recipe "Using Haiku as a sub-agent" takes the image route on purpose. Apple's financial statement PDFs are full of tables, and those tables are hard to parse with traditional PDF parsers. The recipe finds it easier to convert the pages to images and hand those to the model. In its Python code, each PDF becomes a list of PNG images encoded as base64, a text representation of the image bytes. The images are then passed to Claude Haiku 5.5 (`claude-haiku-5-5`), which acts as a sub-agent: a model call that extracts the relevant information from one quarter's report.